**Q: Is there a record when someone creates an admin API key, and does it say which key?**

Yes on both counts. The Compliance API activity type `admin_api_key_created` records that an admin API key was created, and its `admin_api_key_id` field, a required string, holds the tagged ID of the new key. The `actor` object describes who performed the action. An optional `scopes` array lists the scopes granted to the key and is empty for legacy non-scoped admin keys.

This request returns only key creation records:

```
GET /v1/compliance/activities?activity_types[]=admin_api_key_created
```

The `admin_api_key_updated` and `admin_api_key_deleted` activity types also have an `admin_api_key_id` field, which holds the tagged ID of the key that was updated or deleted.